Jun's note-taking app crashes whenever the connection drops while Claude is streaming an answer, and the words already received are lost. He wants to keep them and report the problem cleanly.

With the Anthropic Python SDK, he puts the Messages API stream inside `try`, collects the text in a variable, and catches two errors:

```python
import anthropic
import httpx2

client = anthropic.Anthropic()
partial = ""

try:
    with client.messages.stream(...) as stream:
        for text in stream.text_stream:
            partial += text
            print(text, end="", flush=True)
except (anthropic.APIError, httpx2.TransportError) as error:
    print(f"\n[interrupted: {error}]")
```

The `...` stands for the `model`, `max_tokens` and `messages` arguments. `anthropic.APIError` comes from an error event in the stream or from a request that fails before streaming starts. `httpx2.TransportError` comes from a dropped connection. The `httpx2` library installs with SDK version 1.0 and later, and earlier versions use `httpx`. After an interruption, `partial` holds the text that arrived.